**I do tax paperwork and read the occasional contract. Who is PDF Tools meant for, and which documents does it take?**

According to its Claude marketplace listing, PDF Tools is best for people who need more than a viewer. The examples it names are operators processing forms, lawyers organizing contracts, accountants handling tax documents and researchers reviewing papers, along with anyone who wants local PDF file operations with their chosen MCP host. The listing says it works with forms, contracts, research papers, technical manuals, invoices, financial statements, scanned documents, municipal packets and encrypted PDFs. For scanned documents, note that the local runtime does not currently bundle OCR.